A mixed picture is the result to expect from an engagement census, the count of how often a Claude app's transcripts show each scaffold instruction being acted on. One measured case illustrates it. The plan-file instruction was engaged in 17 of 20 runs, while the forced-reasoning ritual counted zero everywhere. Engagement has to be judged per instruction, because a prompt can hold followed and ignored lines side by side.